`Senior-PM-Interview-Guide.docx` is the interview guide in the worked example of job-post-builder, a hiring skill in Anthropic's Small Business plugin. Its structure follows the reference file `interview-guide-structure.md`. The guide begins with a one-paragraph role summary reminding interviewers what they are assessing, then a stage map that lists each stage, interviewer and competency. A section for each interview stage comes next, three in this example, and the guide ends with a scoring rubric and a debrief guide.